**Winning over retail employees who doubt AI**

To answer staff who have been let down by earlier technology, a retailer can admit those disappointments openly, judge AI by its real effect on customer experience and sales in addition to technical metrics, and give employees clear ways to provide feedback and shape implementation. It can also promise to retire any AI application that fails to deliver on its value proposition and stress that AI adds to human creativity in merchandising and marketing instead of replacing it. These measures are recommended in Anthropic's Enterprise AI Transformation Guide for Retail.